**Q: I keep a personal `~/.claude/CLAUDE.md`. I assume that stops Claude Code from falling back to a project's `AGENTS.md`, since a `CLAUDE.md` exists?**

It doesn't. In `claude-md-or-agents-md`, the default mode of Claude Code's built-in agents-md plugin, the fallback to `AGENTS.md` is blocked only by the project's own instruction files. Those are a `CLAUDE.md`, `.claude/CLAUDE.md` or `CLAUDE.local.md` in any directory from the root down to the working directory. If one of them exists, the whole project is left to the Claude Code engine and the plugin stays out.

Four things do not count as the project's own files: the organization's managed file, your `~/.claude/CLAUDE.md`, a `.claude/rules` file, and an added directory's `CLAUDE.md`.